**How do I send a fixed number of calls at a capped rate with the MCP Inspector CLI?**

I don't want a timed run. I'd like precisely 500 calls to my MCP tool, and gently please, no faster than 50 a second. Can the Inspector do that?

Combine a request count with a rate limit:

```bash
mcp-inspector --cli <server> --method tools/call --tool-name search \
  --tool-arg query=mcp --load --load-requests 500 --load-rate 50
```

This example calls a tool named `search` with `query=mcp`. `--load-requests 500` ends the run after 500 calls have been started, and `--load-rate 50` starts at most 50 calls per second, spaced evenly. The 10-second default duration applies only when `--load-requests` is absent, so this run makes exactly 500 calls.